Three Claude Managed Agents (beta) concepts keep configuration apart from execution.

| Concept | Role | Content |
| --- | --- | --- |
| Agent | What runs | Model, system prompt, tools, MCP servers, skills |
| Environment | Where it runs | A cloud or self-hosted sandbox |
| Session | The run itself | A running agent instance |

The first two are configuration. The session performs a specific task and generates outputs.